# Troubleshooting: MCP log messages are missing or the request fails

This entry covers Logging in Model Context Protocol (MCP) version `2026-07-28`, where the feature is deprecated but still specified. Servers send log messages as `notifications/message` notifications.

**No log messages arrive for a request.** Check whether that request's `_meta` includes `io.modelcontextprotocol/logLevel`. A server MUST NOT emit `notifications/message` for a request without it, and a level set on an earlier request does not count, since the opt-in is per request.

**The field is set, yet nothing arrives.** This can be correct behavior. The server MAY send messages at or above the requested level before the final response, but it is not obliged to, and events below the threshold are not covered. Also look at the server's capabilities: any server that emits log notifications MUST declare `{"capabilities": {"logging": {}}}`.

**The client is waiting on a `subscriptions/listen` stream.** That is the wrong place to look. Log notifications are request-scoped, and the server MUST NOT deliver them on a `subscriptions/listen` stream or on any stream except the one carrying the response to the request that set the level. Read that response stream instead.

**The request is rejected with `-32602`.** This JSON-RPC code means Invalid params, and a server SHOULD return it when the `io.modelcontextprotocol/logLevel` value is not a recognized level. A shortened name such as `warn` is not one of the levels; the correct value is `warning`.

**The request fails with `-32603`.** This code is Internal error, used for internal errors and not for an invalid level.